**Q: Our company runs Claude Desktop with its own model provider. I replaced a Cowork plugin I'd uploaded and the new build is broken. Can I get the old one back?**

Yes. When an organization deploys Claude Desktop with its own model provider, replacing or editing a plugin that you uploaded keeps the version that came before it, up to 20 of them.

Open the plugin and go to its **Files** tab, which lists the kept versions. Select **Roll back** to put an earlier one back in use.

Don't remove the plugin as a way to start fresh if you want that history: removing it removes its versions as well.